**Finding what is behind a metric**

A briefing line saying that a metric dropped may leave you wanting the cause. Asking Claude for more on that alert brings back the threads, tasks and history tied to it, which together show what is moving the figure. For a fall in pipeline velocity, that could include the full #sales thread and discussion of slipping deals. This kind of follow-up is available after a daily briefing in Cowork, the workspace where Claude connects to messaging, task tools and dashboards.